**Should history be trimmed while another model handles a turn?**

For a conversation that might return to Claude Sonnet 5.6, the answer is no: send everything. Suppose that turns one to three run on Claude Sonnet 5.6, turn four runs on Claude Sonnet 5.5, and turn five comes back. With the complete history sent throughout, Claude Sonnet 5.6 can read its earlier reasoning on turn five. On turn four, the API itself leaves that reasoning out, because it drops Claude Sonnet 5.6's thinking blocks from requests to other models, with Claude Opus 5.6 as the single exception.